Effort, a parameter supported by Claude Opus 4.8, had `high` as its default value when the model launched on May 28, 2026. The default did not vary with how the model was reached: it applied across all surfaces, which included both the Messages API and Claude Code. Leaving the effort parameter unset on Claude Opus 4.8 therefore meant running at `high`.